A product manager is planning several Zoom integrations and has to tell the team which kind of app each one needs. The `zoom-oauth` skill in the Zoom plugin for Claude (repository anthropics/knowledge-work-plugins) sorts Zoom authorization into four use cases and gives an app type for each:

| Use case | App type |
|---|---|
| Account Authorization | Server-to-Server |
| User Authorization | General |
| Device Authorization | General |
| Client Authorization | General |

Four use cases therefore map onto only two app types. Account Authorization alone uses a Server-to-Server app, and the remaining three share the General type, differing in grant type, the way the app obtains its token. For his plan, backend automation on the company's own account needs a Server-to-Server app. The product for outside users, the smart TV app and the Team Chat chatbot each call for a General app.